**Briefing: page dimensions and positions in pdf-lib and pdfjs-dist**

Both JavaScript libraries in the PDF skill reference of Anthropic's anthropics/skills repository read dimensions first and use them for later steps. pdf-lib, which writes PDFs, asks the page for its size. pdfjs-dist, which renders PDFs in a browser, asks for a viewport.

**Setting the size in pdf-lib.** After `await PDFDocument.create()`, the call `pdfDoc.addPage([595, 842])` produces an A4 page, and `const { width, height } = page.getSize()` reads the two values back. Fonts are embedded beforehand, with `await pdfDoc.embedFont(StandardFonts.Helvetica)` or the same call on `StandardFonts.HelveticaBold`.

**Placing elements.** Content near the top of the page is positioned by subtracting from the height, so the invoice example puts its title at `height - 50`. Styled text goes through `page.drawText(text, { x, y, size, font, color })`. A shape such as a header background goes through `page.drawRectangle({ x, y, width, height, color })`, and the example sizes it at `width - 80`. Colors are built with `rgb()`, such as `rgb(0.2, 0.2, 0.8)` for the title.

**Laying out a grid.** Table-like content is an array of rows with one `drawText` call per cell. The x value rises for each column (`xPos += 120`) and the y value falls for each new row (`yPos -= 25`).

**Sizing a canvas in pdfjs-dist.** The viewport is requested at a chosen scale, and its height and width are copied onto the canvas. The canvas's `'2d'` context and the viewport are then passed to `page.render`, whose promise is awaited.

```javascript
const viewport = page.getViewport({ scale: 1.5 });
const context = canvas.getContext('2d');
canvas.height = viewport.height;
canvas.width = viewport.width;
await page.render({ canvasContext: context, viewport: viewport }).promise;
```